**We run Managed Agents tools in our own sandbox with `EnvironmentWorker`. Am I stuck with the standard tools, or can I add my own and swap some out?**

You can change them, by dropping down one level in the SDK. `EnvironmentWorker`, the helper that polls for work in a self-hosted environment and executes tool calls, runs the built-in toolset by default. To add or replace tools:

1. Create an `AgentToolContext(workdir=, client=, session_id=)`.
2. Use that context with the beta toolset helper, which is `beta_agent_toolset(env)` in Python and `betaAgentToolset(env)` in TypeScript.
3. Pass the resulting tools to the lower-level `tool_runner()`.

This customization belongs to the SDK path. The worker shipped with the `ant` CLI has a fixed toolset.